Kenji writes internal software for a publishing house. A colleague asked him to build both sides of a connection between the company's manuscript catalog and an application that uses Claude on Amazon Bedrock, using the open standard for it. He has never built either side.

The Model Context Protocol (MCP) module of the Claude Academy course "Claude with Amazon Bedrock" has lessons for this work. It opens with "Introducing MCP" and then covers MCP clients, project setup, defining tools with MCP, the server inspector and implementing a client. The next lessons are defining resources, accessing resources, defining prompts and prompts in the client. An MCP review and a quiz on Model Context Protocol finish the module. Kenji can work through the lessons in order at academy.claude.com, from project setup through tools, resources and prompts.